`roles/orgpolicy.policyAdmin` on the Google Cloud organization is the role needed for policy changes when setting up customer-owned storage on Google Cloud Storage for Enterprise Frontier Safeguards (EFS), a beta feature. Project Owner doesn't include it. On the project itself, the setup needs either Project Owner or all four of `roles/storage.admin`, `roles/cloudkms.admin`, `roles/iam.roleAdmin`, and `roles/serviceusage.serviceUsageAdmin`.